**Do I have to wipe the chat bubble when a fallback model takes over?**

*I figured the second model starts its answer from scratch, so I planned to clear the UI whenever a `fallback` block shows up in the stream.*

Leave the text where it is. Under server-side fallback, which retries a refused Claude API request on another model in the same call, the fallback model continues from the text that already streamed. Nothing on screen needs removing at the handover, so keep appending text deltas from the new text block that follows the `fallback` block. The case that does call for discarding text is a stop reason of `refusal`, meaning no model answered.

Server-side fallback is a beta feature (header `server-side-fallback-2026-07-01`) on the Claude API and Claude Models on Google Cloud (Anthropic managed), supporting models such as `claude-opus-5-6`.